Ten days after the first request, a customer emails an updated version with new quantities. Chloe, who handles incoming quote requests, is about to log it as a fresh job.

The intake form contract in Anthropic's claude-for-manufacturing plugin handles this with a link. The form that the `customer-inquiry-intake` skill emits has an optional header field, `supersedes_rfq`, set when a request for quotation (RFQ) revises an earlier one. It links the revision to the earlier RFQ and does not duplicate it. On a first-time request the field is null:

```yaml
supersedes_rfq: null
```

The contract gives the reason: a revised RFQ that creates a second inquiry is how a plant ends up quoting the same job twice against different requirements. Chloe's update should be tied to the original through `supersedes_rfq`.